The value `files-api-2025-04-14` belongs to the beta period of the Claude Files API, the service for uploading files and referencing them from messages. It is the old beta header, and the API has since left beta. Java code built on Claude Java SDK 2.56.0 or later leaves the header off and calls `client.files()` directly, as this upload does.

```java
FileMetadata meta = client.files().upload(
    FileUploadParams.builder()
        .file(Paths.get("/path/to/doc.pdf"))
        .build());
```